`anthropic_version` is a request body field in cURL calls to Claude Models on Google Cloud (Google managed). It is not sent as a header on this offering. The value is either `vertex-2023-10-16` or API version `2026-10-21`. A body using the first value looks like this:

```json
{
  "anthropic_version": "vertex-2023-10-16",
  "max_tokens": 1024,
  "messages": [{"role": "user", "content": "Hey Claude!"}]
}
```